Whether a team keeps its projects on GitLab.com or runs a self-managed GitLab instance, the same Claude Code integration applies. Support for both setups is stated on the Claude plugin marketplace page for the GitLab plugin, the DevOps integration that links Claude Code directly to a GitLab instance for handling repositories, issues and wikis.